The hive-inspection app of a beekeeping cooperative turns dictated notes into tidy log entries, and this morning every save fails with a 400 error. The developer knows that the app calls the Claude API with API version `2026-10-21`, and that each request still carries an old output-tuning setting copied from a tutorial.

That setting is `top_p`. API version `2026-10-21` removed three request parameters, `temperature`, `top_p` and `top_k`, and a request on that version that includes any of them returns a 400 error. The repair is to delete them from the request rather than try different values. Anthropic recommends guiding model behavior through prompting instead, so the developer writes the requirement into the prompt: "Record each inspection as hive number, queen seen or not, brood condition and next action, in that order."